**I'm fairly new to the Claude Agent SDK in Python. I have a skill called `security-check`, and I'd like my script to trigger it on purpose instead of hoping Claude picks it. Is that possible?**

It is. Pass `/security-check` as the prompt to `query()` from `claude_agent_sdk`, and iterate over the messages with `async for`:

```python
import asyncio
from claude_agent_sdk import query, ClaudeAgentOptions, ResultMessage


async def main():
    async for message in query(
        prompt="/security-check", options=ClaudeAgentOptions(max_turns=10)
    ):
        if isinstance(message, ResultMessage) and message.subtype == "success":
            print(message.result)


asyncio.run(main())
```

The slash followed by the skill's name dispatches that skill directly. In Python you recognize the outcome with `isinstance(message, ResultMessage)` together with `message.subtype == "success"`, and `message.result` then holds the text the skill produced. The skill's file, such as `.claude/skills/security-check/SKILL.md`, has to exist first.